# Pull request: defer the tool catalog and tighten the triage answer

**Scope.** Issue-triage agent on Claude Sonnet 5 through the Claude API, prompt caching on.

**Change 1: catalog behind tool search.** The agent's two core tools stay loaded on every request. Each added definition is now marked `defer_loading`, so it sits behind tool search.

*Rationale.* Anthropic measured a 20-issue triage run on Claude Sonnet 5 on August 19, 2026, with caching on:

| Configuration | Cost per run |
| --- | --- |
| All definitions loaded, 7 tools | $0.55 |
| All definitions loaded, 502 tools | $1.02 |
| Added definitions deferred, any of 7, 17, 52, 102, 252 or 502 tools | $0.55 to $0.56 |

At 502 tools, deferral was about 45% cheaper.

*Risk.* In that test every tool call went to the agent's own two tools. No run touched a catalog tool or the tool search tool, so the numbers price idle definitions and say nothing about cases where a deferred tool is needed. We should test those cases ourselves.

**Change 2: one-line final answer.** The closing step now follows the pattern Anthropic tested: exactly one line shaped `DECISION | LABEL | REASON`, with the allowed DECISION and LABEL values spelled out, REASON held to a single clause under 15 words, and the final sentence "Output nothing after that line."

*Rationale.* On Claude Sonnet 5, that instruction used 39% fewer output tokens than a two-line LABEL and SUMMARY answer, even though the two-line version already said "Be concise."

**Reviewer note.** These were separate measurements on one triage job, so their savings should not be added together as a forecast.